**Our agent definitions live in git and a CI job pushes them to Claude Managed Agents. We also have a small admin screen for manual edits on other agents. Same update logic for both?**

Treat them differently. The CI job is a declarative apply loop that owns its agents, which is the case where omitting `version` fits: each update applies unconditionally, whatever version the agent is at.

The admin screen is an interactive caller, and for those, supplying `version` is the recommended default. Send the version the screen last read, and the update goes through only if the agent hasn't moved on; otherwise it returns a 409, and you reread the agent and retry. Claude Managed Agents is in beta.